Which beta string to send depends on how the Claude API `fallbacks` parameter (server-side refusal fallback) is written. A list of models accepts either `server-side-fallback-2026-06-01` or the July value. The scalar `fallbacks: "default"` is stricter and needs the July one. Apart from those two, every string of the `server-side-fallback-*` pattern is answered with a 400 error. The single value that suits both shapes is `server-side-fallback-2026-07-01`.